Amara's team deploys the same agent in three places: a desktop app with a person watching, developers' laptops, and a throwaway build container. She wants different amounts of human sign-off in each and has begun sketching her own approval switch.

The Claude Agent SDK already has one. The permission mode option, `permission_mode` in Python and `permissionMode` in TypeScript, controls whether the agent asks for approval before it uses tools. It takes six values: `"default"`, `"acceptEdits"`, `"plan"`, `"dontAsk"`, `"auto"` and `"bypassPermissions"`.

For the desktop app she picks `"default"` with a tool approval callback, which surfaces approval prompts. On laptops, where the agent edits files, she picks `"acceptEdits"`. The container is the only place for `"bypassPermissions"`, which is reserved for CI, containers and other isolated environments. The option is a field on `ClaudeAgentOptions` (Python) or `Options` (TypeScript).